Planning comes first ("Lay the groundwork"), followed by supplying context ("Give AI the context and goals it needs") and forming habits ("Build good habits for working with AI"). After that, learners delegate whole workflows ("Learn to work agentically"), test how far AI can go ("Find the edge of Claude's evolving capabilities"), and measure new models ("Set benchmarks for the progress that matters to you"). These six parts make up AI Fluency for Scientists, a beta course on Claude Academy.